Before a quarterly planning meeting, the lead developer of a language-flashcard app shortlists Claude Fable 5.2 for writing example sentences. A colleague mentions that the company's Claude Platform organization is still on legacy zero data retention, known as Legacy ZDR.

That arrangement has to be addressed before any code is written. Claude Fable 5.2 requires 30-day data retention, and so does Claude Mythos 5.2. Anthropic classes both as Covered Models. Neither is available under Legacy ZDR unless Anthropic expressly authorizes it, so choosing Claude Mythos 5.2 instead would run into the same requirement.

The team should treat access as an open question. While the organization stays on Legacy ZDR, setting the model to `claude-fable-5-2` or `claude-mythos-5-2` isn't enough on its own, and Anthropic's express authorization has to come first.